**The Assignments tab in the Okta app for Claude**

The Assignments tab of the Okta app for Claude is where an admin selects the people or Okta groups that should access Claude through single sign-on (SSO). What follows depends on the provisioning method. If SCIM is enabled, Okta provisions the assigned people automatically. If the organization uses JIT, each person is provisioned on their first SSO login. SCIM is limited to Enterprise plans and eligible Console organizations, while Team plans can use JIT.